**Getting a history of managed settings changes in Claude Code**

An administrator who wants to see how the organization's centrally delivered Claude Code configuration has changed starts by contacting the Anthropic account team, which handles access to this history. The records are audit log events for server-managed settings, the Teams and Enterprise feature that delivers settings from Anthropic's servers, and they come through audit log export or the compliance API.